**Old server values file: what do I edit first?**

*Kubernetes redeploy of an older self-hosted Claude Managed Agents release. Someone mentioned that large threads can be killed. Which setting prevents that?*

It's `server.resources.limits.memory`, and setting it is the first change in the Kubernetes redeploy. In the old server values file, give it the limit that you run now. That's `6Gi` unless you changed it, in which case you use your own value.

The reason is that the old chart has a 4 GiB limit. Under that limit, a session that has a thread larger than 512 MiB ends permanently. Make the edit before you stop anything or run the server chart's `helm upgrade`.